**I've used Claude Code for ages, and my notification preferences seem to sit in `~/.claude.json` rather than `settings.json`. Are they dead now?**

They are still read. For `preferredNotifChannel`, which chooses how Claude Code alerts you locally when a task completes or a permission prompt is waiting, Claude Code also reads a value that an older version left in `~/.claude.json`. The same holds for `inputNeededNotifEnabled`, the setting for phone push notifications when a prompt or question needs your input.

Both keys can go in any settings file: `~/.claude/settings.json`, `.claude/settings.json`, `.claude/settings.local.json`, or managed settings. In `/config` they appear as **Local notifications** and **Push when actions required**, the latter only with feature-flag fetching on.